Filtering for plugin marketplaces whose last synchronization went wrong means matching four values: `failed_auth`, `failed_content`, `failed_limits` and `failed_transient`. A marketplace showing `success` or `in_progress` falls outside that filter, and so does one showing `null`, which means that no synchronization has been attempted so far. All of these values come from the `sync_status` field of the `plugin_marketplace` object in the Plugins API for Claude Enterprise organizations, and the field reflects only the latest synchronization.